**Q: If managed authorization breaks on our identity provider's side, everyone in our Claude Enterprise org loses the connector until it's fixed, right?**

Not if the connector has both connection methods turned on. Claude Enterprise custom roles offer Individually, where members sign in with their own account, and Managed authorization (beta), where they connect automatically through your identity provider. When both are on for a connector, Claude attempts managed authorization first. Should that attempt fail, members can still sign in individually with their own account and keep using the connector while the identity provider problem is being resolved. This fallback applies to connectors that have both Individually and Managed authorization enabled.